**Q: Streaming inside a worker agent: must I parse events by hand, or can I just get the finished message? Python, Claude API.**

You can get the finished message. The subagent in the Claude API orchestration-mode example, which fans subtasks out to parallel agent loops, opens a stream in a `with` block and calls `stream.get_final_message()`:

```python
with client.messages.stream(
    model=model,
    max_tokens=64000,
    system=subagent_system,
    output_config={"effort": EFFORT},
    tools=[BASH_TOOL, REPORT_TOOL],
    messages=messages,
    timeout=REQUEST_TIMEOUT_SECONDS,
) as stream:
    response = stream.get_final_message()
messages.append({"role": "assistant", "content": response.content})
```

Here `subagent_system` is the worker's system prompt, `EFFORT` is `"xhigh"`, the two tools are bash and `report_findings`, and `REQUEST_TIMEOUT_SECONDS` is 600. The last line appends the whole `response.content` to the history as an assistant turn, before the loop looks at the stop reason.